handoff.md is the file that the early reachability audit, stage 2 of the Claude Security plugin's attack-surface-analysis skill, writes for stage 3, following the specification in SKILL.md. It contains the pin (the reference from the starting instructions that every reachability claim is relative to), the entry points, and the authentication boundary locations, one per mechanism with file:line. It also holds a summary of the implemented state machine (state variables and dispatch structure), the security enforcement points recorded along the way, counts of intended-early and unintended-early items, summary numbers, and open items.